In `feature-name-YYYY-MM-DD`, the usual template for Claude API beta names, the first part is a feature name with hyphens between its words. The remainder is the beta's release date, ordered year, month, day. `mcp-tunnels-2026-06-22` fits the template. Betas are experimental features, and their names follow this form typically, with no guarantee that every one does. For that reason the value to send in the `anthropic-beta` header is always the exact name that the feature's documentation gives.